Dx Winforms is a plugin in the Claude marketplace, made by DevExpress. Its listing places it in two categories, Engineering and Code, and gives its developer tier as Verified. In the marketplace, that tier has a specific meaning: Verified plugins come from developers whose identity Anthropic has verified. The plugin itself bundles skills for DevExpress WinForms components such as the Data Grid and Charts.